`credential_auth_required` is an HTTP 400 error for Claude Tag Bundle credentials, the secrets that a Bundle holds for outside services. In this beta API it means that an update left the secret out while doing one of two things: letting the credential match a request that it did not match before, or changing a setting in `auth`, the object that says how the credential authenticates. The code is the value of `error.details.error_code` in the response body.